To have web fetch retrieve every page through an MCP tool that the organization runs itself, an administrator of a third-party (3P) Claude Desktop deployment marks one entry in `managedMcpServers`. Only one server may carry the mark, because web fetch turns off otherwise. The field that does this is `replacesBuiltinTools`, which was added in the Claude Desktop release of 2026-12-01, v18.19841.1.